An investment analyst at a family office wants to measure how far a client has strayed from target allocations, but breaking each fund into its underlying holdings yields categories that don't match the client's policy document.

For Addepar, the portfolio-rebalance-review skill in Anthropic's Claude for Financial Advisors plugin says to query portfolio data with lookthrough turned off for drift purposes. Lookthrough is the decomposition of a fund into its underlying constituents, and the skill treats it as a separate risk-review lens. An IPS, the document of allocation targets that drift is measured against, names its sleeves at the fund-commitment level, while lookthrough silently returns an incompatible set of buckets with no warning.

The skill adds a grouping rule for Addepar queries: group by `direct_owner`, not `account`, because `account` is not a valid grouping key and errors.